Two brothers who run a bicycle repair shop disagreed about how to learn a new tool. Theo preferred a workshop he could attend in a city, while Ansel would sooner watch a session from the shop's computer. Both wanted some instruction on using Claude for their business.

Anthropic's announcement of the 27 new integrations for Claude for Small Business, a plugin that runs in Claude Cowork, named an option for each of them. It said that free workshops in 10 US cities and partner webinars would run through the fall. Theo's choice depended on whether he could reach one of those 10 cities, and Ansel's was a webinar.

The brothers could also begin without waiting for a session: install the plugin in Claude Cowork, run `/smb-onboard`, connect their tools, and pick a task.